**Q: The Intake & Assessment step of Anthropic's prior authorization skill lists APPROVE/DENY/PEND, so it issues denial recommendations out of the box, correct?**

Not in default mode. Subskill 1, "Intake & Assessment" (`references/01-intake-assessment.md` in the anthropics/healthcare Prior Authorization Review Skill), does list its recommendation as APPROVE/DENY/PEND. The skill's README qualifies that: by default the AI recommends only APPROVE or PEND and never DENY. The decision logic is configurable in `rubric.md`.

The recommendation is the last job of one consolidated subskill, which first collects the request details, validates provider credentials and medical codes, searches for applicable coverage policies, extracts clinical data and maps it to policy criteria, and assesses medical necessity.